Five provider demos in anthropics/claude-quickstarts are started by webhook: `cloudflare-containers/`, `cloudflare-worker/`, `daytona/`, `modal/` and `vercel/`. Whichever one a reader deploys, the demo agent is identical, and so is the self-hosted environment it runs against. Because they are common to all five, the agent and the environment are written down one time in a shared location, the directory `managed-agents/self-hosted-sandboxes/webhook-demo/`.